**Q: I got through the Agent SDK workshop faster than the rest of my group. Is there anything in the repo for people who want to keep going?**

Yes. The `anthropics/agent-sdk-workshop` repository has an `extend/` directory for participants who finish early or want to keep building after the workshop ends. It holds recipes, which are guides to extending the repo with your own components. They cover adding a tool or a sub-agent to the shared library, creating a sixth breakout for your own use case, swapping mock JSON for a real API call, and getting JSON output instead of prose. If you haven't decided what to build, `extend/ideas.md` offers ideas.